# Questions about settings after Claude Desktop's automatic copy

Claude Desktop on third-party (3P) can automatically copy chats, tasks, and Code sessions that it stored on the computer under an earlier third-party configuration. These answers cover the settings around them.

**Will my old global instructions overwrite new ones?**
No. Instructions already set under the new configuration are kept. The copy brings your global instructions and, unless you paused it, your memory, and new tasks use them without delay.

**Do my Always allow choices carry over?**
They don't. Connector sign-ins, files attached to Code sessions, and app preferences such as the model, per-tool permissions, and notifications are also left behind.

**Will a connector I turned off come back on?**
In version 20.12914.0 or later, turned-off tools and connectors remain off and tools set to ask keep that setting. This doesn't hold if the connector has another name in your organization's configuration.

**What happens to a scheduled task that ran in bypass permissions mode?**
It arrives on **Auto** if the app offers that mode, as does a task that already ran on **Auto**. Any other task loses its permission mode, and its runs wait for you whenever an approval is needed until you set the mode again.

**Why is one of my organization's optional plugins still off?**
Its origin matters. Plugins from the organization's plugins directory, or from a marketplace at its gateway or bootstrap server address, are turned on again. Other marketplaces, such as a git repository, need 2.42304.0 or later and the same repository or URL as before.